**Q: We run several forms and popups on a WordPress site and need to know which ones bring in leads that sales accepts as qualified. What does the Automations.app plugin offer for that kind of measurement?**

Use `wordpress-lead-quality-attribution`, a skill in the WordPress Lead Generation & CRO - Automations.app plugin in the Claude marketplace. It measures qualified leads from a WordPress URL, and it works from aggregate reports.

The skill diagnoses four things: attribution, UTM coverage (UTM tags are link parameters that mark where traffic came from), accepted form events, and CRM-qualified counts, which are leads marked as qualified in a customer relationship management system. It also compares forms or popups on qualified leads, which is the comparison you are asking about.